`terraform destroy` treats two Claude Managed Agents resources differently under the Anthropic Terraform provider (beta). For an `anthropic_beta_environment` resource, it deletes the environment. For an `anthropic_beta_agent` resource, it archives the agent. The command only gets that far after `deletion_protection = false` has been added to both blocks and applied, since deletion protection is on by default.